A `503` from Add Project Tag Value, the Claude Admin API endpoint at `POST /v1/organizations/apps/project_tag_keys/{project_tag_key_id}/values`, does not mean that the write failed. The value may have been added to the project tag key's list despite the error status. Retrying the request is safe. The endpoint is part of the Admin API for project tags, which is in beta for eligible Claude Enterprise organizations.